Before committing to an application based on one dot of a chart, a researcher should check the program's own page. The caution applies when the researcher attached no spreadsheet in the Claude.ai chat and Claude supplied the numbers itself. Foundations that publish no rates are the shakier cases, while figures for major federal mechanisms come out approximately right. The values to verify are the Claude-populated success rates on the grant options chart.